Learners on a Portuguese practice app ask for reading passages about this week's news, so the Python backend needs Claude to look things up online.

The Claude API's web search tool covers this. It is a server tool, executed by the API rather than by the app, and one entry in `tools` declares it:

```python
client = anthropic.Anthropic()
tools = [{"type": "web_search_20250305", "name": "web_search", "max_uses": 10}]

response = client.messages.create(
    model="claude-opus-5-6",
    max_tokens=4096,
    messages=[{"role": "user", "content": "Find recent news from Lisbon for a reading exercise"}],
    tools=tools,
)
```

Keeping the list in a variable is useful because it may be needed twice. If `response.stop_reason` is `"pause_turn"`, the API paused a long-running turn, and the continuation request must include the same `tools` value. A paused turn can end on a search that has not run, and the API returns a validation error when that tool is missing.